**I'm new to Claude Code. When Claude runs something like `npm install`, is it contained in any way, or does it have free run of my machine?**

Out of the box, it has your access. The shell commands that Claude runs in Claude Code, such as package installs and tests, can change any file you can edit and connect to any website or server you can reach.

Bash sandboxing is the feature that contains them. It runs Claude's shell commands in a sandbox, meaning a set of limits that your operating system places on a running program. It's off until you turn it on, which you do by running `/sandbox` in Claude Code and choosing a sandbox mode. Linux and WSL2 need two packages installed first. Bash sandboxing isn't a security boundary.